Sandbox nodes are reserved at a solar panel installer's software team, whose agent drafts system layouts by running code. The nodes can't run gVisor or Kata, and the developer needs an object that tells Kubernetes to start agent pods as standard containers.

For self-hosted Claude Managed Agents, this is a RuntimeClass for `runc`, which the developer creates by hand. The value `runc` appears twice, as `metadata.name` and as `handler`. The definition is saved as `runc.yaml`:

```yaml
apiVersion: node.k8s.io/v1
kind: RuntimeClass
metadata:
  name: runc
handler: runc
scheduling:
  nodeSelector:
    cma.anthropic.com/sandbox-node: "true"
  tolerations:
    - key: cma.anthropic.com/sandbox-node
      operator: Equal
      value: "true"
      effect: NoSchedule
```

It is applied with `kubectl apply -f runc.yaml`. The `scheduling` block stays in, since sandboxes can otherwise run beside other workloads while sharing the node's kernel. This setup is for clusters outside Google Kubernetes Engine (GKE).